To save a few dollars, the developer of a youth-soccer match-recap writer removed the production setup from tonight's timing script. The script now lists four candidate Claude API setups and nothing else, on the reasoning that everyone already knows how the live version performs.

The measured latency search for the Claude API puts it back. The current setup is the baseline, and the baseline belongs among the configurations of every pass. A configuration is one mix of model, effort and thinking, and a pass runs a set of them over the same tasks, interleaved. Tonight's script therefore needs five entries: four candidates plus the live recap setup, taking turns across the same match reports. The same holds for each later pass, including the final re-run of the chosen results, so every candidate is compared with a baseline that ran alongside it.